**Building a volunteer management system with Claude**

A volunteer management system is the set of documents and tools a nonprofit uses to define volunteer jobs, bring people into them, stay in touch and record their work. Claude Academy covers this in the use case "Create a volunteer management system," which is filed under Operations, is carried out in Claude and takes about 15 minutes. In it, a nonprofit has Claude produce role descriptions, onboarding processes, communication templates and tracking tools, with the aim of professionalizing volunteer management and helping the program scale.

The case for using Claude here rests on its ability to process complex information and synthesize frameworks. An organization that would otherwise piece documents together over weeks can develop a complete system in hours.

In the example, a tutoring and reading nonprofit receives four core deliverables from Claude:

1. **A role descriptions document**, which defines each volunteer position.
2. **A complete onboarding guide**, which takes a new volunteer through the joining process step by step.
3. **A communication template library** of emails and messages.
4. **A volunteer tracking system**, built as an Excel workbook.

These materials are detailed enough for staff who are new to volunteer management to implement them. The onboarding guide walks through each process in order, the templates carry customization instructions, and the Excel workbook uses clear labels and notes. Claude Academy also suggests creating one more short document, a simple "How to Use This System" overview, which orients staff to which materials to use and when.